Logged meals, nutrient gaps, Alma Score trends and coaching history are the four things that come into Claude conversations when a user connects the nutrition coach Alma, according to Alma's Claude marketplace listing. The listing presents these items together as the user's full nutrition context, carried from the AI coach into Claude.